**Can Claude handle legal documents, and is there a worked example I can start from?**

Yes. Legal summarization is a documented use case on Claude Platform: Claude reads legal documents, pulls out the key information, and shortens legal research. Typical applications are reviewing contracts, preparing for litigation, and regulatory work, where the aim is to save time while keeping the process accurate.

For a working starting point, open the summarization recipe in the Claude Cookbook at https://platform.claude.com/cookbook/capabilities-summarization-guide. It contains an example implementation of legal summarization built with Claude, so you can see how one is put together before writing your own.